**The verification handshake for MCP webhooks**

The verification handshake is one way for an endpoint to prove it wants deliveries under the Model Context Protocol Events extension (SEP-3415, created 2026-10-05, Final). Before activating delivery to an unverified `(principal, url)` pair, the server POSTs a signed control envelope with a single-use, short-lived nonce:

```json
{"type":"verification","challenge":"<nonce>"}
```

The endpoint returns the nonce in the body of a `2xx` response:

```json
{"challenge":"<nonce>"}
```

The server compares the two values in constant time and activates delivery only when they match.